**Q: I'm having trouble picturing how a smaller customer could outrank a bigger one in lead-finder's ranking. Is there an example?**

There is a hypothetical one in the Ideal Customer Profile guide of the lead-finder skill, which belongs to Anthropic's Small Business plugin. It compares a USD 40,000 customer who takes 70 days to pay and left after a year with a USD 22,000 customer in year four who pays in 12 days. The guide says the first is not better than the second. The comparison illustrates ranking by value, which the guide defines as `value = total revenue x tenure in years, discounted for slow payment`. The larger customer has more revenue, but a short tenure and slow payment both count against it.